**Q: I'm drafting an on-call rota ahead of our Enterprise Frontier Safeguards signup. A colleague remembers a single one-week window for Anthropic's alerts. Correct?**

That's only half of it. Before your company accepts the terms for Enterprise Frontier Safeguards (EFS), which is in beta, Anthropic's Verification Portal can ask you to confirm that you'll meet two deadlines for Anthropic's alerts. The first is to respond within 48 hours. The second is to report back within 7 days. A rota built around the week alone would miss the earlier one. If you're unsure what a response or a report must cover, ask your Anthropic account team or contact Anthropic support before you accept the terms.